**Q: I thought every Claude Code managed setting locks down when it's invalid. So a typo in our version requirement blocks everyone?**

No. Many managed keys do fall back to a restrictive reading, such as `availableModels` becoming an empty allowlist, but the two version keys are deliberate exceptions. `requiredMinimumVersion` and `requiredMaximumVersion` fail open by design: Claude Code drops an invalid value and doesn't enforce it.

The practical risk is therefore the reverse of what you expected. With a malformed value, the minimum or maximum version you intended isn't in force until you correct it. After changing either key, run `claude doctor` on a machine, since it lists each invalid entry with its source and field.